Beta is the status of the browser and computer use SDK toolsets on every platform that supports them. These toolsets are Python and TypeScript SDK classes that connect Claude to a web browser or a desktop. The Claude API, Claude Models on Google Cloud, Amazon Bedrock, Claude Platform on AWS and Microsoft Foundry each offer them through the Messages API, each with that same status. Support is limited to select models, and the set of models depends on the platform.